# Briefing: how Claude for Manufacturing pages keep figures in context

Several rules in the Claude for Manufacturing artifact style guide (`shared/artifact-style.md`, in anthropics/claude-plugins-official) attach explanation to a figure so that plant staff can interpret it. This briefing covers four of them.

**A headline number gets a context line.** The stat tile displays the one number that matters at large size, with a label and a plain line beneath. According to the guide, the context line is what makes the tile useful, since "a number alone is not an answer." The `.stat-figure` class uses `--font-mono`, `--text-3xl` and `tabular-nums`.

```html
<div class="stat-tile">
  <div class="stat-figure">412 / 447</div>
  <div class="stat-label">Work orders joined</div>
  <p class="stat-context">35 unmatched, all inside a known export window gap.</p>
</div>
```

**A count gets example rows.** Skills are told never to show counts by themselves. Each finding comes with two or three real rows. The stated reason is that a count tells someone a problem exists, while an example row tells them what the problem is.

**A live dashboard gets two clocks.** Instead of one "Generated" line, its header shows when this version was published ("Updated") and how fresh the data beneath it is ("data as of"). These times are different, and only with both can a reader decide whether the run or the export is to blame for a stale number.

**An unreadable source gets a row.** The freshness banner, the table of data sources at the top of export-based pages, is never left empty. A source that could not be read is listed with a status rather than omitted. Sources that are stale or missing are moved to the top of the list and marked with a `--critical` or `--warn` pill.